Alt text on a math figure should give a student what is needed to work the item without doing that work for them. This is the rule for a figure's `<desc>` description, and it is applied equally to alt text on slides. When a figure must be exact, Claude is told to draw it with a short Python script, in matplotlib or plain SVG. Both instructions cover slide decks made by Anthropic's `k12-check-for-understanding` skill, which builds formative math checks.